**Where the Claude Models API reports thinking support**

Four thinking type configurations are reported for a Claude model: `adaptive`, `between_tools`, `disabled` and `enabled`. The Claude Models API groups them as keys of a `ThinkingTypes` object, and that object is the value of a field called `types`. Beside `types` is a boolean, `supported`, stating whether the model supports the thinking capability. The object that contains both fields is `ThinkingCapability`.

```
supported: boolean
types: ThinkingTypes
```